A privacy team that needs to alter a single setting in its practice profile, such as an escalation contact, does not have to sit through the full cold-start setup interview again or hand-edit YAML. In the privacy-legal plugin from Anthropic's anthropics/claude-for-legal repository on GitHub, that job belongs to the `customize` skill. The user types `/privacy-legal:customize` and can follow it with the name of a profile section or a plain description of what should change.